Samira's travel-planning app lets Claude ask users clarifying questions and use a claude.ai connector tool that her company's administrator set to `ask`. She allowed both tools, yet her approval function keeps receiving them.

The Claude Agent SDK sends three kinds of calls to the `canUseTool` callback even when an allow rule matches: `AskUserQuestion`, MCP tools whose server sets `_meta["anthropic/requiresUserInteraction"]`, and connector tools the organization set to `ask`. The MCP annotation requires Claude Code v2.1.199 or later.

In any mode other than `dontAsk`, Samira answers these calls in the callback. A connector call is recognizable by the reason it carries:

```text
Your organization requires approval for this tool
```

Switching to `dontAsk` mode wouldn't wave them through. That mode turns each prompt into a denial, so all three kinds are denied.